`DEMO_ALLOWED_HOSTS` and `DEMO_LOG_LEVEL` are environment variables read in `demo_common/host.py`, the shared host code of the examples in Anthropic's anthropics/commerce-agents repository. `DEMO_ALLOWED_HOSTS`, unset by default, takes comma-separated Host values that the API answers to besides `localhost` and `127.0.0.1`. `DEMO_LOG_LEVEL` defaults to `INFO`, which writes one line per model call, and `DEBUG` adds each request and response.

```bash
DEMO_LOG_LEVEL=DEBUG
```